**`/code-review` and `git diff` after an unsupervised run**

`/code-review` is the Claude Code command that walks the changes from a run and flags issues, and it is the first step in verifying work that you did not supervise. The second step is reading the diff with your own eyes. In order, the two steps are:

```
/code-review
git diff
```

Both steps look at the diff, meaning the actual changes to the files. That is the place to begin, ahead of the summary that Claude wrote about what it did.